`client.organization` is where the SDK exposes the Claude Enterprise Plugins API, as in Python. The spelling differs in some languages: C# and Go use `client.Organization`, Java and Rust use `client.organization()`, and PHP uses `$client->organization`. The `ant` CLI offers the same endpoints under `ant organization`. The SDK and the CLI both send the `anthropic-version` header automatically.

```python
client = anthropic.Anthropic()

plugins = client.organization.plugins.list(owner_type="organization", limit=20)
```